The `cold-start-interview` skill is the setup step of the `employment-legal` plugin in Anthropic's GitHub repository anthropics/claude-for-legal. It asks which states and countries have employees, reads seed documents (the company handbook and three termination memos), and builds a jurisdiction-aware escalation table. The skill is meant for three situations: a fresh install, a CLAUDE.md configuration file that still contains `[PLACEHOLDER]` markers, and a re-run with the `--redo` or `--check-integrations` flag.

```
/employment-legal:cold-start-interview
```